Fetching a JWT-SVID (SPIFFE identity token) from a debug container or host shell yields nothing if the Idira Secure Workload Access node group's policy doesn't match that container or shell. A Python script for inspecting claims therefore belongs where the workload itself runs. When running Python there is not possible, send a test request to the Claude API using Workload Identity Federation and look up the claims in the Claude Console, under Authentication events.